**Q: My host process can't read another process's memory use, but I'd like to watch how much `srt-proxy` consumes. Any way to get it to report on itself?**

There is an environment variable for exactly that case. Set `SRT_PROXY_REPORT_RSS_MS` to a positive integer N, and `srt-proxy`, the standalone proxy from Anthropic's Sandbox Runtime, writes its resident set size to stderr every N milliseconds. Each line has this form:

```
srt-proxy rss <bytes>
```

A value of 1000, for instance, gives one line per second. The setting is a diagnostic intended for hosts that cannot read another process's memory use. For general logging there is a separate switch, the `--debug` flag, which logs to stderr.